**If I keep climbing the MCP ladder, I eventually get promoted to Lead Maintainer, right?**

Not through ordinary advancement. SEP-2148, "MCP Contributor Ladder" (created 2026-01-15), reserves the Lead Maintainer role for project founders, and it passes by succession only. The advancement path that the proposal lays out runs from first-time contributor through Core Maintainer.

The Lead Maintainer is the ultimate authority in the Model Context Protocol project. The role holds every Core Maintainer privilege (final decision authority and governance participation) and adds two more: veto authority and the power to appoint Core Maintainers. This describes the design as accepted, since SEP-2148 is Final and kept as a historical record.